`model-builder` is a financial-analysis template for Claude Managed Agents in Anthropic's `anthropics/financial-services` repository. It builds DCF (discounted cash flow), LBO (leveraged buyout), 3-statement and comps models and delivers them as a file. The steering event that directs its session takes a model type, a ticker and assumptions:

```
Build <dcf|lbo|3-stmt> for <ticker>, assumptions: {...}
```

Its leaf workers, the three subagents it calls, are data-puller, builder and auditor. Among them builder is the only one with `Write`.